**Besides tickets, what can Claude look up or change in Pylon?**

Accounts, contacts and users. The Pylon integration listed in the Claude Marketplace has three tools for accounts: `get_account`, `search_accounts` and `update_account`. It also includes `get_contact` for retrieving a contact and `get_user` for retrieving a user. The coverage differs by record type. Accounts have get, search and update tools, while the only tools named for contacts and users are those two get tools. These five sit alongside five others for support issues, for a total of ten tools connecting Claude to Pylon's customer support platform.